The network administrator at a veterinary clinic chain has written a small service that approves or rejects what staff send to Claude. She searches claude.ai for a place to connect it and finds she cannot change anything.

What she is looking for is Inference hooks, the feature that sends governed prompts to an organization's own AI security server and gets an approval or rejection before Claude runs inference. Two conditions decide whether she can use it. The chain must be a Claude Enterprise organization, since no other kind of organization has Inference hooks. Whoever does the setup must also hold the `organization:manage` permission in claude.ai, and that permission belongs to just two roles: Owner and Primary owner. If her account has neither role, she hands the setup to a colleague who is an Owner or the Primary owner.